`ant apply` normally prints its plan for Claude API resources and waits for approval at an interactive terminal. Where the `ant` CLI has no terminal, as in CI, it still prints the plan but then stops with this message:

```text
cannot ask for confirmation without a terminal; re-run with --yes to apply, or --dry-run to see the plan only
```

The two flags it mentions are the ways forward. `--yes` carries out the plan with no confirmation prompt, while `--dry-run` displays the plan and exits without applying.